An analyst assessing a basis trade in bond futures needs the future priced, the cheapest-to-deliver (CTD) bond identified, and the gross basis, net basis and implied repo rate worked out. One command in Anthropic's anthropics/financial-services repository on GitHub does these jobs together and finishes by assessing the trade opportunity. It belongs to the partner-built LSEG Financial Analytics Plugin and is invoked as `/analyze-bond-basis`.